A support engineer's small app reads his own Zoom inbox. His team now wants it to read across the whole account, and he wonders whether the wider permission comes with a different set of API calls.

It comes with the same set. In the classic OAuth scopes reference of the Zoom plugin for Claude (`anthropics/knowledge-work-plugins` repository), the named permissions `mail:read` and `mail:read:admin` list the same 16 APIs. Twelve come in list-and-get pairs for emails, email threads, draft emails, labels, email filters and mailbox delegates. The other four get an email's attachment, get the mailbox profile, get the vacation response setting and list the mailbox's history of events.

What changes is the reach: `mail:read` covers the user's own mailbox content, while `mail:read:admin` covers all mailboxes' content under the account and account-level settings.